**Is there a short rundown of what changed in Anthropic's consumer terms in April 2024, or do I have to read the whole document?**

Anthropic published a rundown in its Privacy Center, in a support article titled "Terms of Service Updates". The article covered the key changes to Anthropic's Consumer Terms of Service that took effect on April 15, 2024, and it listed four of them.

Treat that article as a summary only. It picked out the key changes and did not reproduce the terms themselves. Anthropic encouraged users to read the updated Terms of Service in full, so the article is useful for orientation, while the complete Terms of Service are the place to check exact wording.